**The Conquest MCP Server in the Claude marketplace**

The Conquest MCP Server is a listing in the Claude marketplace that connects Conquest to Claude. Its one-line description reads: "Conquest's verifiable AI financial advice engine in Claude — create plans, review client goals, and apply SAM strategies right where you work." Three activities are named in that line: building a plan, reviewing a client's goals and applying a strategy.

SAM stands for Strategic Advice Manager®, which is Conquest's AI expert system. The listing gives SAM a specific role, saying that it "does the math, so every number stays explainable and auditable." By that account, the calculations come from Conquest's expert system, and Claude is the place where the user works with the results.

Once the server is connected, a person working in Claude can pull up a client's plan, check how far the client has progressed toward their goals and explore the strategies that SAM offers. All three can be done without context switching.

The listing also states what it expects this arrangement to produce: "faster meeting prep, more robust plans, and deeper client conversations." Those three outcomes are the listing's own claims about using Conquest in Claude, as is the statement that the numbers remain explainable and auditable.